A developer is rebuilding a market research bot on Managed Agents. The earlier version called the Messages API and gave Claude a set number of tokens for reasoning, but the developer can't find where that number goes in the agent's configuration.

No such place exists. A thinking budget (`budget_tokens`, part of the deprecated extended thinking feature) can be set only on the Messages API. With Managed Agents, the control is effort, which is set on the agent's model.

What happens underneath depends on the model. On Claude 4.5 models, Managed Agents switches on manual thinking by itself, with a fixed budget that developers can't change. On newer models it uses adaptive thinking. The developer therefore drops the token number from the rebuild and sets effort on the agent's model.